A wobbling object and a spinning object in an animated Slack GIF differ only in how the rotation angle is computed. An angle that changes linearly produces a spin, and an angle that follows a sine wave produces a wobble. Either way the rotation around the center is done with PIL's `image.rotate(angle, resample=Image.BICUBIC)`. This guidance appears as the spin/rotate concept of the slack-gif-creator skill in Anthropic's anthropics/skills GitHub repository.